**Q: I assumed an alias was fine for provisioning people into Claude, since it belongs to the same Google account. Which address should I be sending?**

Send Google's `primaryEmail` attribute, for both SCIM provisioning and SAML sign-in. An alias and a primary email are different strings, and Claude requires an exact match, so sharing a Google Workspace account doesn't help. The most common mismatch is SCIM sending an alias while SAML sends the primary email, or the reverse. `primaryEmail` is the most reliable source. Use it rather than email aliases, addresses derived from an organization unit, or custom schema fields, which can be blank for some people. This matters for Claude Enterprise plans and Console organizations that use SCIM provisioning.